**Passing arguments to a headers helper**

Sometimes the program that produces request headers for a managed MCP server in Claude Desktop on 3P needs arguments. Write them as a list, one argument per item, in the order the program should receive them, and set that list as `headersHelperArgs` on the server's `managedMcpServers` entry. Two cautions apply. Other processes on the device can see the arguments, and so can anyone reading the app log, so keep secrets out of them. Also, if a device has an app version that doesn't read the key, the helper gets launched there without any arguments. Nothing is set by default.